Three weeks have passed since a criminal defense clinic last wrote to one of its clients, and the student newly assigned to the file isn't sure what a progress letter should say.

The `status` skill in the legal-clinic plugin, found in Anthropic's anthropics/claude-for-legal repository, sets the contents of a client-facing update at four items. The letter says what has happened since the client last heard from the clinic. It says what happens next and when. It says what the client needs to do, if anything. It ends with how to reach the clinic, meaning the phone, hours and student name.

The student runs `/legal-clinic:status client` and gets a draft under the headings "What's happened," "What's next," "What you need to do" and "How to reach us." When no action is required, the template offers: "Nothing right now — we'll let you know when we need something from you."